**How many Claude API requests does one batch of, say, 40 comments take?**

One. A batch moderation function in Python makes a single `client.messages.create` call, and its one user prompt carries both the list of messages and the unsafe content categories. In this shortened version, `client` is your Anthropic Python SDK client:

```python
def batch_moderate_messages(messages, unsafe_categories):
    unsafe_category_str = "\n".join(unsafe_categories)
    messages_str = "\n".join(
        [f"<message id={idx}>{msg}</message>" for idx, msg in enumerate(messages)]
    )
    assessment_prompt = f"""Determine the messages to moderate, based on the unsafe categories outlined below.

<messages>
{messages_str}
</messages>

<categories>
{unsafe_category_str}
</categories>"""
    return client.messages.create(
        model="claude-haiku-4-5-20251001",
        max_tokens=2048,
        messages=[{"role": "user", "content": assessment_prompt}],
    )
```

A complete version also spells out a JSON format for the violations and parses the reply. The pattern suits moderation that needn't be real time. Whether 40 is a good batch size is something to test, as bigger batches might slightly reduce quality.